**`handleParticipantJoined` and `handleParticipantLeft`**

These two functions track attendance in the partner-built Zoom plugin's meeting-events example (anthropics/knowledge-work-plugins), and both read `payload.object.participant`. `handleParticipantJoined` runs on `meeting.participant_joined` and appends an entry with status `in_meeting` to the meeting's stored state:

```javascript
state.participants.push({
  user_id: participant.user_id,
  user_name: participant.user_name,
  email: participant.email,
  join_time: participant.join_time,
  status: 'in_meeting'
});
```

`handleParticipantLeft` runs on `meeting.participant_left`. It finds the stored participant by `user_id` and, when there is a match, sets `leave_time` and changes the status to `left`.